The Claude Code warning `Streaming response ended before any complete data was received` signals doubled traffic: every affected request goes out twice, first as the streaming attempt that came back empty and then as the non-streaming retry. A proxy or gateway that consumes or transforms the streaming response body on the return path is the usual cause. To fix it, configure every proxy or gateway that sits between Claude Code and your model provider so that streaming response bodies and their headers pass through unmodified.